Code that stamps a cache marker on every object it serializes can break two rules when it builds a tool defined in a Claude API message. It may mark both the outer `tool_addition` block and the definition nested inside, although only one of those may be marked. It may also mark a deferred definition (one with `defer_loading: true`), which is never allowed. Both restrictions concern the `cache_control` field on tools defined by value under the `inline-tools-2026-09-15` beta.